A nightly Go job has a Claude Managed Agents session draft release notes. On some nights the job exits cleanly with half the notes and nothing in its log. The code reads the session's event stream in a loop and treats the loop's end as success.

In the Go SDK's beta API, the stream returned by `StreamEvents` is an iterator with three parts. `stream.Next()` advances, `stream.Current()` returns the event, and `stream.Err()` reports a stream error once the loop has ended. The job skipped the third part, so a failed stream went unnoticed.

```go
stream := client.Beta.Sessions.Events.StreamEvents(ctx, session.ID, anthropic.BetaSessionEventStreamParams{})
defer stream.Close()

// send the user message here

for stream.Next() {
    current := stream.Current()
    fmt.Println(current.ID) // handle the event; break when the turn is over
}
if err := stream.Err(); err != nil {
    panic(err)
}
```

With the check placed after the loop, a stream error makes the job fail visibly.